# Interface spec: the course card for a Claude Academy enrollment

The internal learning portal shows one card per enrollment, meaning one member's record for one Claude Academy course, as returned by the Admin API. This is the reference input, a course that is under way. Its times are in UTC.

```json
{
  "type": "academy_enrollment",
  "id": "acen_01JABCDEFGHXYZ",
  "actor": {
    "type": "user_actor",
    "user_id": "user_01J3K4L5M6N7P8",
    "email_address": "sam@example.com"
  },
  "course_id": "acco_tk9do23ky8ac",
  "course_title": "Claude Code 101",
  "status": {
    "type": "in_progress"
  },
  "created_at": "2026-10-03T16:20:00Z",
  "updated_at": "2026-10-04T09:12:30.500000Z",
  "badge_issued_at": null
}
```

It renders as "Claude Code 101, sam@example.com, Started", with no badge icon.

**Status labels**

| `status.type` | Label | Meaning |
| --- | --- | --- |
| `enrolled` | Signed up | No lesson started and no quiz taken on Claude Academy |
| `in_progress` | Started | A lesson was started or a quiz was taken |
| `withdrawn` | Withdrew | The member withdrew from the course |
| `completed` | Done | The course is finished, and the status is final |
| anything else | Not completed | Anthropic can add statuses |

**Fallbacks for `null`**

- **Heading:** `course_title` is the English title, and it is `null` when the course isn't offered to the organization. Show `course_id` instead.
- **Subtitle:** `actor.email_address` is `null` for a member without a verified email address. Show `actor.user_id` instead.
- **Badge icon:** `badge_issued_at` is `null` while the member lacks the course's badge. Hide the icon.
- **Completion date:** `status.completed_at` can be `null` on a `completed` status. Show "Done" without a date.

**Cut from the mockup**

The progress bar, the score chip, the attempt counter and the "hours spent" line are removed. An enrollment carries no lesson progress, scores, quiz attempts or time spent, so these elements have no data behind them.